**Lots of prompt tweaks to try on Claude Fable 5.2. Is there a suggested sequence?**

*Our instructions were all written for earlier Claude models, and I don't want to change things at random.*

There is one. The Claude Platform page at `https://platform.claude.com/docs/en/build-with-claude/prompt-engineering/prompting-claude-fable-5-2.md` includes an order for applying its advice, and it addresses your situation directly with guidance on instructions and harnesses written for earlier models. It applies to both Claude Fable 5.2 and Claude Mythos 5.2. You'll also find prompt text and advice on these topics:

- effort and early stopping
- approvals and code ownership
- progress updates and subagents
- built-up caution
- reports and refusals

Follow the page's order as you revise your existing instructions.